Phase 0 (Discover) of the `oncall-setup` skill in Anthropic's oncall-kit has Claude enumerate every tool or connection available in the session and probe each one read-only. The probes are listing one dashboard, running one trivial log query, listing the last 5 pages or incidents, and reading the repo's CODEOWNERS. Claude is to record what worked, what returned 403 and what doesn't exist. It then writes `STACK.md` from `templates/STACK.md`, with one line per capability (such as metrics or logs) mapped to a concrete connection, plus the probe result and any gaps.